Marta builds the Android app for a bicycle rental company, and its support chat and video run on Zoom. She wants her code to hear back from Zoom's kit while support is in use, and she doesn't know which names to search for.

She needs the listener types. The Android reference map in the Zoom plugin, which lives in the `partner-built` folder of the GitHub repository anthropics/knowledge-work-plugins, gives three of them for the Zoom Contact Center Android SDK:

- `ZoomCCServiceListener`
- `ZoomCCChatListener`
- `ZoomCCVideoListener`

Their names echo three core types on the same map: `ZoomCCService`, `ZoomCCChatService` and `ZoomCCVideoService`. The map lists only the listener names, not their callbacks, so Marta looks those up in the primary reference at https://marketplacefront.zoom.us/sdk/contact/android/index.html. The map's deprecation notes also advise keeping runtime guards for optional callbacks.